**Q: I remember Claude Code showing a waiting message after 10 seconds of silence. Now I see `Waiting for API response · will retry in … · check your network`. That means my request failed, right?**

No, the request is still alive. The banner means Claude Code has waited at least 20 seconds without receiving any data for that request. The countdown in it runs to the moment Claude Code aborts the stalled connection, so data can still arrive before then. Your memory of 10 seconds matches older releases: before v2.1.185, the banner appeared after 10 seconds and used different wording. On gateway connections, such as `ANTHROPIC_BASE_URL` set to a host other than the Anthropic API, v2.1.309 and later wait 45 seconds before showing it.